**Briefing for a product owner: long pauses in a Claude-powered coding assistant**

*What users see.* During a long run of tool calls, a Claude agent can go several steps without writing anything. The person who asked for help has no indication that work is moving.

*What can be built.* Anthropic recommends a small addition to the agent loop on the Claude API. The application counts consecutive steps with nothing for the user to read. Once several have passed, it adds a temporary instruction, called a turn-scoped system message, which lasts until the next user message. Steps in which the agent is already talking get no reminder.

*What the instruction says.* Anthropic's example asks for two things, a brief status and continued work:

> The user hasn't heard from you in a while: say in a few words what you're doing, then continue.

*What to expect.* Anthropic tested the reminder on Claude Opus 5.5. The share of coding tasks with a long silent stretch fell by roughly half, and cost showed no measurable change. That result was measured on that one model and on coding tasks, and it describes a reduction, so some long silences remained.

*What it runs on.* The pattern is in beta, under the header `thinking-display-updates-2026-08-18`. It supports `claude-opus-5-6`, `claude-opus-5-5`, `claude-sonnet-5-6`, `claude-sonnet-5-5`, `claude-mythos-5-2`, `claude-mythos-5-1`, `claude-fable-5-2`, `claude-fable-5-1` and `claude-fable-5`. It is eligible for zero data retention (ZDR), with restrictions that apply to Covered Models.